**Q: A customer asks why their Red Team Access tier is off. Is there a reason code in the Claude API user profile that I can show them?**

The response has no such reason. In `programs.cyber.tiers`, the map of Cyber Verification Program tiers, Red Team Access is key `b`, and each tier has a `status` with two possible values: `active` when the tier applies to the profile, and `inactive` otherwise.

```json
"b": {"status": "inactive"}
```

An `inactive` tier can be in review, declined, withdrawn, never applied for, or approved but not applied to this profile, and the response does not say which. Avoid showing "declined" on the strength of this value alone. Tier statuses normally appear when you retrieve the profile with no user-profiles beta header.